**What does `inferenceBedrockServiceTier` do, and can I set it to `priority` for our Mantle deployment?**

You can write it, but Amazon Bedrock Mantle ignores it. In Claude Desktop on 3P (third-party inference), `inferenceBedrockServiceTier` is an enum key, available since version 1.5186.0, that accepts `flex` or `priority`. The app sends the chosen value as the `X-Amzn-Bedrock-Service-Tier` header, and you leave the key unset for on-demand. With the Bedrock Mantle provider the key has no effect, because only `inferenceBedrockRegion`, `inferenceBedrockBearerToken` and `inferenceBedrockBaseUrl` apply among the `inferenceBedrock*` keys.